For a packaging review tool, a Python developer must ask Claude many separate questions about one saved JPEG and would rather send the picture only once. The Files API handles this in two steps with the Anthropic Python SDK: upload the image, then refer to it by the returned ID.

```python
import anthropic

client = anthropic.Anthropic()

with open("vision-example.jpg", "rb") as f:
    file_upload = client.files.upload(file=("vision-example.jpg", f, "image/jpeg"))

message = client.messages.create(
    model="claude-opus-5-6",
    max_tokens=1024,
    messages=[{
        "role": "user",
        "content": [
            {"type": "image", "source": {"type": "file", "file_id": file_upload.id}},
            {"type": "text", "text": "List the text visible in this image."},
        ],
    }],
)
print(message.content)
```

The file is opened in `"rb"` mode, and the `file` tuple gives the filename, the open file and the media type. `file_upload.id` goes into the `file_id` field of a source whose type is `file`, and later requests reuse it. This source type is unavailable on Amazon Bedrock and Claude Models on Google Cloud (Google managed).